**Q: If Claude recommends four ad changes through the Small Business plugin's ad-manager skill, I'll be asked about each one separately rather than approving a whole plan. Right?**

Yes. The ad-manager skill in Anthropic's Small Business plugin tells Claude not to bundle changes behind one approval, because an owner who agrees to "the plan" has not agreed to several separate money decisions. Four changes mean four blocks and four yeses, presented in priority order. The first is the one that saves money, since it is the easiest to approve and it funds the rest. The skill's warning is that bundling is how a USD 400 adjustment becomes a USD 2,000 one that nobody remembers agreeing to.